Being unable to submit a connector for review in the Claude Console can come down to how your organization is configured rather than to the connector itself. The Console route is closed for sign-up from your connector (the **Continue with Claude** dialog box, in beta as part of Signing in with Claude), and Anthropic support takes its place, when the Console organization has a data setting such as a customer-managed encryption key, zero data retention, or HIPAA readiness.